An Agent Skill on the Claude Platform is organized as a folder. Skills use a file named `SKILL.md`, and that file follows a defined format. Authoring an Agent Skill therefore involves two structural matters: laying out the skill's folder, and writing `SKILL.md` in the format that Anthropic specifies for it.